Every month, a senior accountant at a property management firm retypes the same depreciation entry and rebuilds her account comparisons from a blank spreadsheet. She wonders which habits are costing her the most time at close.

Both appear among the common bottlenecks in the close-management skill of Anthropic's finance plugin. The manual journal entry bottleneck is caused by recurring entries being prepared manually each month, and the skill's solution is to automate standard recurring entries in the ERP, the company's enterprise resource planning system.

Slow reconciliations are caused by starting from scratch each month. The solution is continuous or rolling reconciliation, in which accounts are reconciled during the month instead of all at month-end. The skill also lists both practices among its prerequisites for a 3-day close. It does not provide financial advice, and qualified financial professionals should review all close activities.